A front-end developer named Tomasz is rehearsing a demo and expects the answer to type itself out word by word. Instead each reply lands in one finished block. He is running the Chat SDK × Claude Managed Agents quickstart, a browser research analyst built on Vercel's Chat SDK with one server-side Managed Agents session per conversation.

The quickstart's debugging table lists two likely causes for replies that arrive but never stream. One is that the org does not have session streaming enabled, in which case no `event_start` event ever arrives. The other is that the Anthropic SDK installed in `node_modules` is older than 0.109.0 and does not know about `event_deltas`.

Tomasz can check the installed SDK version and whether `event_start` ever shows up. In either case only the streaming is missing, and everything else still works.